An escape-room company runs a hint-giving agent on its own server, with puzzle solutions supplied as reference files. The developer already took away shell access, but a home-built "save note" tool overwrote one solution file halfway through a game.

Removing the shell was half of the fix. In Claude Managed Agents (beta), a memory store attached with `access: "read_only"` is never updated from a self-hosted sandbox, but only the `write` and `edit` tools refuse to touch its local files. Keeping the sandbox copy unchanged takes two restrictions together:

1. Disable the `bash` tool for that agent.
2. Give the agent no custom tools or MCP servers that write to the sandbox's filesystem.

The note tool therefore has to go or stop writing to the sandbox's disk. A read-only volume at the store's path is no substitute, because the worker fails the work item if anything already exists there.